# Prompt-based hooks in Claude Code

A hook is a handler that Claude Code runs automatically at a specific point in its lifecycle. A command hook executes a shell command. A prompt-based hook, declared with `type: "prompt"`, runs no Bash command and instead hands the decision to a language model in three steps:

1. Claude Code sends the hook input, which is JSON describing the event, and your prompt to a Claude model.
2. The model answers with structured JSON that contains a decision.
3. Claude Code processes that decision automatically.

## What you write

Two fields are mandatory. `type` must be the string `"prompt"`, and `prompt` holds the text that the model receives. Inside `prompt`, the placeholder `$ARGUMENTS` marks where the hook input JSON goes. If you leave the placeholder out, the input still reaches the model, because it is appended to the end of your prompt.

## What the model returns

The evaluating model must respond with JSON in this shape:

```json
{
  "ok": true | false,
  "reason": "Explanation for the decision",
  "impossible": true | false
}
```

The `ok` field carries the verdict. The `reason` field is required whenever `ok` is `false`, and `impossible` is optional.

## What approval means

A verdict of `ok: true` is not a grant of permission. Claude Code handles the action exactly as it would if the hook did not exist, so an action that normally raises a permission prompt still raises one. The effect of `ok: false` differs from one event to another.